**Q: A colleague told me the Claude Academy science course gives an official yes-or-no ruling on which data can go into an AI tool. If I match their answers, am I covered?**

No, on both counts. The lesson "Decide what data you can share with AI", in the beta course AI Fluency for Scientists, uses four categories instead of two: share it, change it first, ask first, or don't share it. The course also says plainly that its own sort of the example cases is not a rule. Your institution's policy and the agreements you hold are what decide, so matching the course's answers doesn't clear you to share. If you ended up more cautious than the course was, that is fine.